Server-side compaction that happens during an agentic turn does not reset a task budget, the beta Claude API feature that gives Claude an advisory token allowance per turn. Tokens the turn consumed before the compaction still count. Tokens from before the turn do not, even when a compaction at the start of the turn summarizes them. Today that exclusion applies only to the budget carried across a server-side compaction; earlier turns' history still counts while it remains in the context.